The culprit in an event-ticketing assistant on Claude Mythos 5.1 has just turned up, and the developer is about to paste the whole comparison report into a public forum thread to ask for advice.

That report came from `prefix_diff.py`, the script that compares consecutive captured Claude API requests to locate edits that break preserved thinking, the check that ties a `thinking` block to everything sent before it. Its output is not safe to share, because the attribution lines quote the content that changed:

```text
messages[2] (user) content[1] (text) removed: {"text":"<reminder>Answer in one sentenc...
```

On real captures, such quotations come from the conversations end users had. The shareable artifact is a different one: the `--json` output of the replay probe `drop_block_probe.py`, which has no message content, once it has been searched for part of the API key or token.